**Q: What values can `speed` take on a server-side fallback entry, and what does each do? Cheat sheet, please.**

A: Server-side fallback on the Claude API passes a refused request to another model, and each entry has four options for `speed`:

- **Unset:** for a request with `speed: "fast"`, the attempt runs fast where fast mode is available and has room, and standard otherwise.
- **`"standard"`:** the attempt runs at standard speed.
- **`"fast"`:** the attempt runs fast only. On a model with no fast mode, the whole request returns a 400 error.
- **`null`:** the meaning depends on the beta. With `server-side-fallback-2026-07-01` it means standard speed. With `server-side-fallback-2026-06-01` it counts as unset.

Check which beta you send before you rely on `null`.